**Q: Our Zoom bot on Windows needs to answer inside an existing chat thread. Where does the thread's identifier come from?**

It comes from `IChatMsgInfo::GetThreadID()`, where `IChatMsgInfo` is the Zoom Windows Meeting SDK's chat message object. You then set that ID on the reply with `SetThreadId(const zchar_t*)` on the message builder, `IChatMsgInfoBuilder`. Watch the capitalization, because the getter ends in `ID` and the setter ends in `Id`. The Windows chat example in the partner-built Zoom plugin (Anthropic's knowledge-work-plugins repository) lists the thread ID among its common pitfalls, and its threaded reply is built this way:

```cpp
builder->SetContent(message);
builder->SetReceiver(0);
builder->SetMessageType(SDKChatMessageType_To_All);
builder->SetThreadId(threadId);  // Reply to existing thread
```

The reply is then built with `Build()` and sent with `SendChatMsgTo`.